Agentic AI, as Anthropic's guide "Claude for the financial industry" describes it, means "systems that act on the work, not just answer questions about it." The guide places it in a longer pattern: across trading, underwriting, lending, and advising, it says, the financial industry has historically been fast to adopt any technology that offers an edge in research and productivity, and today that technology is agentic AI.